The session rail is a panel to the right of the conversation in Claude Desktop Code sessions, added in v2.42304.0 (2026-10-15) and not then in third-party deployments. Its cards include environment, context, connectors, outputs, changes, servers and background tasks. Right-clicking a card's header chooses which cards show, and the Show session rail button at top right brings back a hidden rail. On plans with usage limits, the ring under the message box changed to show plan usage, and context usage moved to the rail's Context card.